**Worked example: a new dashboard that blends two sources**

Suppose an analyst has to build a Google Data Studio report that combines data from Search Console with data kept in Google Sheets. The analyst has the Data Studio Skills - Automations.app plugin from the Claude marketplace. The order below is one sensible sequence for this case, and each step describes a skill as the plugin's listing does.

**Step 1: Settle what the report is for.** The analyst starts with `data-studio-dashboard-brief`. Working toward a real business decision, this skill plans the dashboard, picks the KPIs (key performance indicators), and specifies how the report is laid out. Its description names both Data Studio and Looker Studio, the product's former name.

**Step 2: Give viewers working controls.** The report needs a date range and a dropdown filter. The analyst turns to `data-studio-controls-date-filters`, which designs date ranges, dropdown filters and viewer controls so that each one affects the intended charts and the intended sources.

**Step 3: Investigate the blended numbers.** Once the two sources are joined in a blend, a total looks duplicated and some expected rows are absent. Duplicate totals and missing rows are the two faults that `data-studio-blend-and-join` diagnoses. It does so by matching these properties across the sources:

- grain, the level of detail that each row represents
- keys, the fields on which the sources are joined
- join type
- filters

In this example the first two skills carry out planning and design work, and the third is used to diagnose a fault after the blend exists.